**Feed, cards, or charts: picking a display style**

How should users see what an agent's tools are doing? Sample apps for Claude Managed Agents (beta) in `anthropics/claude-quickstarts` demonstrate three answers. If interactive charts should appear within the conversation, drawn by custom tools, study the CopilotKit app. If the session's event log should become messages alongside tool cards, the assistant-ui app does that. For a running feed of tool calls that updates live as the answer streams in, the model to follow is the app built on Vercel's Chat SDK.